**My Zoom integration refreshes fine the first time, then the next refresh fails with error 4735. What am I likely doing wrong?**

A likely cause is one that the Zoom plugin's token-lifecycle guide (anthropics/knowledge-work-plugins) calls a common mistake: saving only the new access token after a refresh. Zoom issues a new refresh token each time and invalidates the old one, so if your database still holds the old value, the next refresh fails with error 4735 "Invalid refresh token". Update both tokens:

```javascript
const response = await refreshToken(old_refresh_token);
const { access_token, refresh_token } = response.data;

await updateUserTokens(userId, {
  access_token,
  refresh_token // MUST save new refresh token
});
```

The guide's listed action once 4735 occurs is that the user must re-authorize.